Back from a long leave, Sofia opens her terminal and Claude Code won't start. She is puzzled, because her Anthropic API key is still set and she assumed it would act as a fallback. A nightly job under her sign-in has been failing with exit code 1.

Her computer's managed settings name the company's Enterprise Admin Console organization in `allowedAdminConsoleOrgUUIDs` (Claude Code 2.1.336 or later), which allows API keys. Her sign-in to that organization has ended, though. After a sign-in ends, Claude Code doesn't start, even with a key, until the developer takes one of the steps for an ended sign-in.

The key is used while a developer has never signed in or has run `claude auth logout`, unless the managed settings set `enforceAnthropicSignIn`. To keep a job running under a sign-in, run `claude auth login` again in the job's account about every three weeks.